**Rubric readiness**

Rubric readiness, in an eval for a Claude-powered application, has a strict bar: the app's owner would not have scored any pilot case differently from the grader. Pilot cases are the few examples graded as a trial. A single disputed score means that the rubric is not ready. It is then revised and demonstrated on a fresh batch of cases, and the cycle repeats until grader and owner line up. The last step is an explicit yes from the owner on the final version.